**`bedrock:CountTokens` for the Claude apps gateway**

`bedrock:CountTokens` is the permission to grant so that the Claude apps gateway on Amazon Bedrock can use AWS's free CountTokens API:

```
bedrock:CountTokens
```

Claude Code 2.1.260 (September 3, 2026) changed the gateway to count the input tokens of an aborted request with that API. Before the change, the gateway had used a one-token request for the count.